A regulatory affairs specialist at a device company wants the protocol's opening promise to list the exact federal rules by number. In the NIH/FDA clinical trial protocol template, included with the clinical-trial-protocol skill in Anthropic's anthropics/healthcare repository, the first of the two example Statements of Compliance does that.

Statement (1) says the trial will be carried out in accordance with International Conference on Harmonisation Good Clinical Practice (ICH GCP) and the US Code of Federal Regulations (CFR) applicable to clinical studies: 45 CFR Part 46, 21 CFR Part 50, 21 CFR Part 56, 21 CFR Part 312, and/or 21 CFR Part 812. Part 312 concerns Investigational New Drug applications and Part 812 Investigational Device Exemptions.

The statement also declares that NIH-funded investigators and site staff responsible for the conduct, management or oversight of NIH-funded trials have completed Human Subjects Protection and ICH GCP Training.